**Esc in Claude Code's /config menu kept my change**

*I toggled an option in `/config`, changed my mind and hit Esc to back out. The change stuck. Esc always used to cancel. Is this a bug?*

It isn't a bug. The keys in that menu were reassigned in Claude Code 2.1.183 (June 19, 2026). From that release, Esc saves your changes and closes the `/config` menu, where earlier versions reverted them. The same release made Enter and Space do the same job: either key changes the selected setting. To undo a toggle, change the setting back with Enter or Space before you press Esc, since leaving with Esc keeps whatever you selected.